**Reviewer's checklist: analysis of the primary efficacy endpoint**

Use this list to check a draft protocol against Section 9.4.2, Analysis of the Primary Efficacy Endpoint(s), of the clinical trial protocol template in the clinical-trial-protocol skill from Anthropic's anthropics/healthcare repository. Each item applies to every primary endpoint, though endpoints with the same analytic issues can have their statistical approach described as a group.

- **Definition.** The measurement or observation is defined, and its calculation is described if that is not readily apparent.
- **Scale.** The draft says whether the scale is nominal/binary/categorical, ordinal or interval, and whether the endpoint is a single endpoint/summary measure or a repeated measure.
- **Procedure.** The statistical procedure is described, for example multiple regression, repeated measures mixed models, logistic regression or Analysis of Covariance (ANCOVA).
- **Model terms.** Covariates and factors are described, with a rationale for the covariates and an account of how they will be selected to achieve a parsimonious model. Deferral of covariates to the Statistical Analysis Plan (SAP) is noted here.
- **Presentation.** The form of the results is described, such as adjusted means (least-squares means, LSMEANS) with standard errors, odds ratios with 95% confidence intervals, prevalence rates or number-needed-to-treat.
- **Assumptions.** Checks of the assumptions that certain analyses require are detailed; the template's examples are proportional hazards, transformations or, when appropriate, nonparametric tests.
- **Populations.** The populations to be analyzed are described, as discussed in Section 9.3.
- **Incomplete data.** Handling of missing data is explained (for example the type of imputation technique, if any, with justification), along with the approach to outliers, nonadherence and loss to follow-up.
- **Multiple tests.** With more than one primary endpoint, or more than one analysis of an endpoint, the statistical adjustment for Type I error criteria is stated, or reasons are given why it was considered unnecessary.